**Charts in Dx Winforms: 2D only?**

Both 2D and 3D are in scope. The devexpress-winforms-charts skill, one of the skills in the Dx Winforms plugin that DevExpress offers in the Claude marketplace, covers the DevExpress WinForms Chart Control for 2D and 3D data visualization. That control's full type name is `DevExpress.XtraCharts.ChartControl`. The skill addresses the control's element hierarchy, which it lists as ChartControl, Diagram, Series and SeriesView, and it also covers data binding for the chart.